Amara runs a meal-prep service and codes her own MCP App, an interactive UI that renders in Claude. She wants customers to take their grocery list away as a spreadsheet-friendly file and needs the exact call.

`app.downloadFile` does this in `@modelcontextprotocol/ext-apps` 1.1.2 or later. This TypeScript creates and connects the `App`:

```ts
import { App } from "@modelcontextprotocol/ext-apps";

const app = new App({ name: "Shopping list", version: "1.0.0" });
await app.connect();
```

Inside a button's click handler, where `app.getHostCapabilities()?.downloadFile` is set, she sends the file:

```ts
const { isError } = await app.downloadFile(
  {
    contents: [
      {
        type: "resource",
        resource: {
          uri: "file:///shopping-list.csv",
          mimeType: "text/csv",
          text: "item,quantity\nmilk,2\n"
        }
      }
    ]
  },
  { timeout: 600_000 }
);
```

Claude's **Download file** dialog lists `shopping-list.csv`. The `timeout`, in milliseconds, extends the 60-second default wait for a result. An `isError` of `false` means that Claude started the download.